**Where to make the edit for an agent defined in a file**

Two routes exist for moving an agent to a new model in Claude Managed Agents (beta): editing the file that defines it, or updating it some other way, such as through an SDK. For an agent managed from a file with the `ant` CLI, only the first keeps that workflow working. Put the model object, with the new ID and the settings to keep, into the agent's file. An update made outside the file causes the following `ant apply` to refuse to run.